**Less obvious ways to break preserved thinking**

On Claude API models with preserved thinking, such as Claude Fable 5.1, Opus 5.5+ and Sonnet 5.5+, a `thinking` block is bound through its `signature` to the conversation that produced it. Many damaging edits come from code whose author had another goal in mind.

Context management is one source. An application that recovers from a context-length error by cutting old turns has rewritten messages it already sent. Sliding windows, keep-last-N rules, media caps, client-side summaries and "micro-compaction" of old tool results do likewise. For summaries, the right fix depends on whether any turns are replayed verbatim afterward.

Storage is another. Messages reconstructed from ORM or database objects may differ from the wire JSON that was sent, and a deploy, restart, resume or template update can re-render the system prompt or opening message.

The thinking blocks themselves are easy to mishandle. Their text is empty by default because the reasoning travels in the `signature`, so a serializer that discards empty-text blocks removes them silently. Reordering or filtering `thinking` and `redacted_thinking` blocks is a hidden edit, as is an unrecorded retry that strips them after a 400. A block whose text was truncated or re-wrapped triggers its own 400.

Session routing can also fail the check: shared keys or multiplexed users may replay one conversation's block inside another.

Finally, capability changes count. A plan or read-only mode should use `tool_removal` and `tool_addition` with its instructions in an appended message, instead of swapping tools or the prompt in place. Where the system prompt names the tools behind one generic dispatcher, the prompt stays fixed and an appended message announces each change, for example "You can now call X".